**Example-driven documentation pattern (plugin-dev command-development skill)**

Example-driven documentation is a pattern in the documentation-patterns reference of the command-development skill in Anthropic's plugin-dev plugin. A Claude Code slash command written this way opens with a brief "What This Does" statement and moves straight to examples. These show the Input, the Command and the resulting Output, and one more example shows option flags with their result. Only afterward does the command process the user's own positional arguments, `$1` and `$2`.

```markdown
## Your Transformation

File: $1
Format: $2

[Perform transformation...]
```